# How to turn on tool use clearing or compaction with the Anthropic Python SDK

These steps add server-side context management to an agent loop on the Claude API. `MODEL`, `TOOLS` and `messages` stand for your model ID, tool definitions and conversation history.

**1. Clear old tool results.** Tool use clearing removes older tool results once the conversation passes a token threshold, called the trigger. Use the beta client and pass the context management beta flag:

```python
r = client.beta.messages.create(
    model=MODEL,
    max_tokens=2048,
    tools=TOOLS,
    messages=messages,
    betas=["context-management-2025-06-27"],
    context_management={"edits": [{
        "type": "clear_tool_uses_20250919",
        "trigger": {"type": "input_tokens", "value": 150_000},
        "keep": {"type": "tool_uses", "value": 1},
    }]},
)
```

Here clearing starts at 150,000 input tokens and one tool use is kept. Every clear invalidates the prompt cache from the edited point forward, so choose a trigger high enough that clears are rare.

**2. Summarize when the history still matters.** Compaction uses the same `context_management.edits` array. Put a `compact_20260112` entry in it and add a second beta flag. After the conversation crosses the threshold, the API replaces older turns with a summary in place. This call leaves the trigger at its default and keeps prompt caching on:

```python
r = client.beta.messages.create(
    model=MODEL,
    max_tokens=2048,
    tools=TOOLS,
    messages=messages,
    betas=["context-management-2025-06-27", "compact-2026-01-12"],
    context_management={"edits": [{"type": "compact_20260112"}]},
    cache_control={"type": "ephemeral"},
)
```

**3. Steer the summary if needed.** The compaction edit takes an `instructions` string that controls what the summary retains:

```python
{"type": "compact_20260112",
 "instructions": "Summarize the earlier turns. Keep every claim ID and the decision made on it."}
```

Write that string as a complete summarization prompt. It takes the place of the default prompt and is not appended to it.